**Q: New to anthropics/commerce-agents. If I create a `ShoppingAgent` without passing any API client, how does it connect?**

It builds one for you. `ShoppingAgent` and `MerchantAgent`, the Messages API runtimes of the two agents, take an optional `client` argument. When it is left out, they construct `AsyncAnthropic`, which reads three variables from the environment: `ANTHROPIC_API_KEY`, `ANTHROPIC_AUTH_TOKEN` and `ANTHROPIC_BASE_URL`. By default the code calls the Anthropic API. Exporting the last two variables, `ANTHROPIC_AUTH_TOKEN` and `ANTHROPIC_BASE_URL`, points the repository's example APIs at a gateway instead. For GCP Vertex AI, AWS Bedrock or Microsoft Foundry, you pass the matching platform client through `client`.